High-volume and routine tasks went to Haiku, everyday work and analysis to Sonnet, long-horizon work and coding to Opus, and the hardest problems to Fable in the pairing Anthropic gave for Claude's models. One project often draws on more than one of them, Anthropic said, and many organizations run several. Its hypothetical insurer had Haiku tagging and triaging documents while a frontier model assisted an adjuster with a complex commercial claim. The pairing comes from "A guide to cost visibility and control in Claude," published August 4, 2026.